**Can my MCP client keep two listen streams open, one for tool changes and one for resources?**

Yes, in the design of SEP-2575 ("Make MCP Stateless"), a Final Standards Track proposal for the Model Context Protocol created 2025-06-18. A client MAY run several `subscriptions/listen` subscriptions at the same time; that RPC opens a long-lived channel for notifications outside any specific request. One subscription could watch for tools-list changes while a second one receives resource updates. You tell them apart by the JSON-RPC request ID of the `SubscriptionsListenRequest` that opened each one, since that ID identifies the subscription. Keep in mind that SEP-2575 is preserved as a historical record of the accepted design, and later protocol changes are not reflected in it, so the current MCP specification and its changelog are authoritative.